`sandbox.filesystem.denyWrite` in Claude Code has a side effect on Linux and WSL2: when a listed path doesn't exist, the sandbox stands in for it with an unreadable placeholder. The README for the HIPAA settings example in anthropics/claude-code therefore says to create each listed path before deploying. If `~/.yarnrc.yml` is on the list but absent, every `yarn` command stops. Shell files need real content rather than an empty file, because an empty `~/.bash_profile` or `~/.xinitrc` can break a login.